Legal Data Hunter, a legal research plugin in the Claude marketplace, describes its goal as an effort in progress. In its own words, it "is trying to build the world's first omni-jurisdictional legal database." The listing presents this as an aim rather than a finished result, and pairs it with a stated coverage of 160+ jurisdictions.